**Terse one: I'm calling `events.list` on a timer to follow a Claude Managed Agents session from Node. Is there a push option?**

Yes. The Anthropic TypeScript SDK (`@anthropic-ai/sdk`) delivers session events over server-sent events (SSE) through its beta namespace. Await `client.beta.sessions.events.stream(session.id)`, read the result with `for await`, and branch on `event.type`:

```typescript
const stream = await client.beta.sessions.events.stream(session.id);

loop: for await (const event of stream) {
  switch (event.type) {
    case "agent.custom_tool_use":
      console.log(`Custom tool call: ${event.name}`);
      break;
    case "session.status_terminated":
      break loop;
  }
}
```

Add cases for the other types you need, such as `agent.message` and `session.status_idle`. Open the stream before sending your message, since it carries only later events, and reconnect if it closes before the turn is over.